Reading a page and acting on it directly, without standing up a whole desktop, suits jobs like working through a web form from start to finish. For such a page-only task on Claude Platform, the computer use tool (`computer_toolset_20260801`), which drives a desktop through screenshots, mouse and keyboard, is not the nearest match. The better choice is the browser use tool, whose member tools operate on the webpage itself.